Every time her team retires one of its Claude agents on AWS, Olga, a data engineer at a furniture retailer, copies its settings into a wiki page by hand. She would like to capture them automatically and needs to know which columns her table should have.

The response of the beta Archive Agent endpoint of Claude Managed Agents on Amazon Bedrock (`POST /anthropic/v1/agents/{agent_id}/archive`) supplies them. Anthropic's example of the returned `BetaManagedAgentsBedrockAgent` object has `"type": "agent"` and these fields:

- Identity and text: `id`, `name`, `description`, `system`, `metadata`, `version`, `resource_arn`
- Timestamps: `created_at`, `updated_at`, `archived_at`
- Setup: `model`, `tools`, `mcp_servers`, `skills`, `multiagent`
- AWS roles: `created_by`, `execution_identity`

Some values can be empty: `archived_at`, `multiagent` and `resource_arn` are `null` in that example, so Olga lets those columns accept nulls.